**Charges end within seconds and resume only after reapproval**

Consider an app whose customer-billed traffic begins to be refused while two earlier requests are still in progress. Those two finish normally and land on the customer's bill. Later requests that bill the customer stay blocked until the customer approves again and your back end exchanges that approval's code. This pattern is the effect of an unlink in Linked billing (Claude Platform OAuth, beta). It usually takes hold in about 10 seconds, and it doesn't matter whether you or the customer ended the connection.